Late in the evening, a clinic's office administrator is trying to work out how to export next month's appointments from a scheduling tool. The vendor's documentation runs to many pages, and she does not know which one to open. She also wants to read the original instructions before she follows any summary.

If the vendor's docs run on Mintlify, the Mintlify Assistant is the feature meant for her. Mintlify is a platform that companies use to create and share documentation, and Claude powers its assistant. According to Mintlify's Claude Marketplace listing, readers can ask the Mintlify Assistant questions about a company's docs and get answers that link to the pages behind them. The administrator asks her question, reads the answer, and follows the link to the vendor's page to check the steps for herself.